**I run a few teams with very different workflows. Can Claude Tag behave differently in each Slack channel, and can it do more than chat?**

Yes on both counts. Teams using Claude Tag, Anthropic's product for tagging @Claude in Slack, can shape how Claude works in each channel with skills and instructions, so two channels can be set up differently. They can also give Claude access to tools and data, which lets it take action on their behalf and post the results. Anthropic adds that Claude in Slack can share its work in the format the team needs, directly in the thread.